**Our ticket router has Claude reply by calling a tool, and we also log whatever text comes with it. We're on Claude Sonnet 5.6. Does the logging code matter for Claude Opus 5.6?**

It does, if it expects text every time. When the model delivers its answer through a tool, an application on Claude Opus 5.6 has to handle responses that contain no text. The migration checklist gives this step to every starting model, so Claude Sonnet 5.6 is included along with all the Opus models. Make your logger accept a response without text, and take the routing answer from the tool call. Test that path in a development environment before you switch production tickets over.